An operations analyst is scoping an internal assistant and needs to tell her director, in one slide, what an AI client can actually do once it is connected to Zoom's hosted server.

She finds the answer in the Zoom plugin for Claude, a partner-built plugin in the anthropics/knowledge-work-plugins repository. Its zoom-mcp skill says the current Zoom MCP surface, meaning what Zoom exposes over the Model Context Protocol, is centered on four capabilities:

1. semantic meeting search
2. meeting asset retrieval
3. recording resource retrieval
4. Zoom Docs creation from Markdown

Three of the four concern finding and fetching material from meetings and recordings, while the fourth creates a Zoom Doc out of Markdown text. The skill calls this the current shape, so she labels the slide that way. The live list of tools comes from the MCP `tools/list` response.